**`model_binding_mismatch` and `prefix_binding_mismatch`**

`model_binding_mismatch` and `prefix_binding_mismatch` are two `reason` values of a `thinking_dropped` entry, which reports a block removed from the prompt in the beta Messages API's `input_transformations` array (header `anthropic-beta: thinking-binding-controls-2026-08-01`). The first means the requested model may not read the reasoning of the model that created the block. The second means the conversation before the block is different from the one in which it was created. A prefix removal takes the rest of that turn's consecutive thinking blocks too, and each is listed with the same reason.

```json
[
  {"type": "thinking_dropped", "path": "messages.1.content.0", "reason": "prefix_binding_mismatch"},
  {"type": "thinking_dropped", "path": "messages.1.content.1", "reason": "prefix_binding_mismatch"}
]
```